# Worked Example: Four Reviewer Agents and a Cold Claude Prompt Cache

A code-review tool on the Claude API runs four reviewer agents over the same repository context: one for style, one for tests, one for performance and one for naming. The context is large, and input cost dominates. Prompt caching stores a prompt prefix up to a `cache_control` marker so later requests can read it.

**Version 1.** Each agent puts its own role sentence ahead of the shared context, and all four run in parallel. The prompts differ slightly, so the run produces four separate cache writes and zero reads between agents.

**Version 2.** The shared context moves to the front and is byte-identical for every agent, with the marker at its end and the role text after it. The tool sends the style review first and waits for its first streamed token only. It then releases the other three, which read the freshly written entry. An alternative with the same benefit is one worker making four passes in sequence. Reducing the number of lanes over the identical prefix also shifts writes to reads.

**Should the tool pre-warm?** Pre-warming means sending a `max_tokens: 0` request at startup or on an interval. The API runs prefill (processing the input) and writes the cache at the marker, so the first real request avoids cache-miss latency. If a design kept many different prefixes, warming them all speculatively would cost a ~1.25× write each, which can exceed the value of the latency saved. Pre-warming is equally pointless for a prefix that changes per request or user, since nothing is shared, and for one that is small or under the cacheable minimum, since the cold-write penalty is negligible.